**`items.auth.environment_variable.networking`**

`items.auth.environment_variable.networking` describes the outbound hosts on which a vault credential's secret value is substituted. It belongs to the `anthropic_beta_vault_credentials` data source of the public beta Anthropic Terraform provider and has two nested attributes. `limited` contains `allowed_hosts`, a List of String holding the destination hosts of the outbound requests that the credential's secret is substituted into. `unrestricted` has no attributes of its own.

```text
items.auth.environment_variable.networking.limited.allowed_hosts
items.auth.environment_variable.networking.unrestricted
```